A self-service kiosk at a paint store streams color advice from Claude and must show a fallback screen for any failure. The team, which writes Java, Ruby, and PHP, wants one last-resort handler. How far the broadest class reaches depends on the Claude API SDK.

Java's `AnthropicException` and Ruby's `APIError` cover error responses, error events inside a stream, client timeouts, and connection failures, including a connection that drops in mid-stream. PHP's `APIException` covers all of these except the mid-stream drop. In PHP, that drop raises the HTTP client's own exception or nothing at all, so a PHP kiosk also checks that a `message_stop` event arrived. Place the catch-all last, because a class also catches its subclasses.